At a manufacturing company, a product marketer starts a search for brand documents across several linked workspaces. One of them, Confluence, is connected but refuses access when Claude tries to search it. He wonders whether the whole run is lost.

It is not, under the rules of the discover-brand skill in Brand Voice, Tribe AI's plugin for Claude Cowork. The skill searches connected platforms for brand materials, and its error handling addresses a platform that is connected but returns permission errors. In that case Claude is told to do two things: note the gap, and continue with the other platforms.

Discovery therefore carries on across whatever remains reachable, such as the marketer's Google Drive and Slack. Because the gap is noted, the missing Confluence material is recorded as a hole in the coverage instead of being skipped silently.